`message_start` names the requested model, and it has already been sent by the time a fallback occurs partway through a stream. For that reason it can show the wrong model under server-side fallback, the Claude API beta that retries refused requests on another model. After such a fallback, a streaming client should take the model from `to.model` in the last `fallback` block.